**Logging with the Streamable HTTP transport**

A Model Context Protocol (MCP) server that uses the Streamable HTTP transport does not have its stderr captured by the client. Its developer therefore supplies the logging, either with their own server-side log aggregation or with OpenTelemetry. Requests and SSE streams are inspected with standard HTTP tooling, for example curl or the Network panel of the browser's DevTools.